Leo, who administers a Claude Enterprise organization, keeps a hand-written note of which roles go with each team's group. He suspects the note is out of date and wants to compare it with what the system holds.

The Claude API's Get RBAC Group endpoint (`GET /v1/organizations/rbac_groups/{rbac_group_id}`, Claude Enterprise organizations only) gives him something to check against. In its example response, the field `role_ids` is an array of RBAC role IDs, and the ID shown starts with the prefix `rbac_role_`:

```json
"role_ids": [
  "rbac_role_016J8xVtKpDq3Wy9ZmN2hR4s"
]
```

The example lists IDs in this field, so Leo's comparison works best if his note records each role's ID. Because the value is an array even with one entry, any script he writes should loop over it.